Wrapping a request in a `with` block is how Python code tells Claude's client-side fallback middleware (beta, retries refusals on other models) which conversation the request belongs to. The conversation's state isn't handed to `client.beta.messages.create(...)` as a keyword argument. It's opened around the call instead. The object being opened is a `BetaFallbackState`, imported on the same line as the client and middleware classes.

```python
from anthropic import Anthropic, BetaFallbackState, BetaRefusalFallbackMiddleware

client = Anthropic(middleware=[BetaRefusalFallbackMiddleware([{"model": "claude-opus-4-8"}])])
conversation = BetaFallbackState()

with conversation:
    answer = client.beta.messages.create(
        model="claude-opus-5-5",
        max_tokens=1024,
        messages=[{"role": "user", "content": "Why is gets() unsafe in C?"}],
    )
```